**A connect token is close to expiry and no new one can be created**

Time matters when an MCP tunnel's connect token is nearing its expiry and claude.ai refuses to issue another. The current token remains valid up to its expiry date, which is the window for asking your Anthropic account team how to permit new API keys. Both setup tokens and connect tokens depend on that organization setting. In Claude Enterprise, an Owner recognizes this state by the text **Creating tunnel tokens is turned off for this organization**.